Owning the worker that executes an agent's tools is an option in Claude Managed Agents, even though the product is hosted. Ordinarily each session, meaning each run of the agent, gets a sandboxed container provisioned by Anthropic for tool execution. To replace that container with their own worker, the developer chooses an environment of type `self_hosted`.